**Q: Last time I tried, `claude plugin validate` ignored a plugin's MCP config completely. So the only way to find a broken server entry is to load the plugin and dig through logs, right?**

That was true of older versions. Before Claude Code v2.1.281, `claude plugin validate` didn't check `.mcp.json`, the file that holds a plugin's MCP server entries. On v2.1.281 or later, run `claude plugin validate` in your shell on the plugin directory. A server entry that fails the schema is reported as an error, and the plugin doesn't need to be loaded.

If you load the plugin with such an entry in place, Claude Code drops that server and writes `Invalid MCP server config for <server> in <path>` to the debug log.